Lucía works on infrastructure code in a very large repository, with an edited `prod.tfvars` in her working tree. Before she runs a cloud review, she wants to know what actually leaves her laptop.

With ultrareview, the Claude Code research preview started by `/code-review ultra`, the answer depends on the kind of review.

For a **branch review**, Claude Code bundles the repository state and uploads it to a cloud sandbox. The upload follows the rules for uploading a local repository to a cloud session. Those rules cover the size limits, the checkout requirements, and what happens to uncommitted changes in files named like credentials or keys, such as `.env` and `*.tfvars` files. Lucía's repository size and her edited file both fall under them.

For a **pull request review**, such as `/code-review ultra 1234` on a `github.com` repository, Claude Code uploads nothing from her machine.